When a member of a Claude API organization needs a different organization role, the request is `POST /v1/organizations/users/{user_id}`, which the beta Organization endpoints call Update User. When the member should no longer be part of the organization at all, the same path is sent with the `DELETE` method instead, as `DELETE /v1/organizations/users/{user_id}`, and that operation is Remove User.